**Glossary: terms used in a Claude model × effort cost search**

**Grid.** The layout of candidate configurations. Each row is a Claude model tier, ordered by capability, and each column is an effort notch, running from low to high. A *cell* is one tier at one effort.

**Quality floor.** The minimum acceptable eval score, pre-registered, meaning fixed before results arrive.

**Acceptable region.** The cells that clear the floor. They cluster in the upper right of the grid, and the cheapest of them lies near the region's lower-left boundary.

**Staircase walk.** A monotone path that starts in the top-left corner and follows the boundary of the acceptable region. It visits roughly (tiers + effort notches) cells, where a full grid needs (tiers × effort notches), and the cells it leaves out are the expensive corner. When the eval is cheap, the main gain is pre-registrable discipline more than dollars: one measured program ran its whole grid for about $20 all-in.

**Cost band.** The range of cost across one tier's row. Inside a row, cost climbs as effort climbs, which was measured in every row of both programs studied. Between rows there is no such guarantee, because measured bands of different tiers can overlap.

**Extension.** The frontier tier above the default top row, where one exists. It stays outside the grid and serves as a quality probe, not a cost candidate, because it has repeatedly priced above the top row's medium-effort cell. In one measured migration it cost about 7× the eventual winner.

**Cost-plausibility screen.** The test that decides, for a given workload, whether that tier really belongs outside the grid.